SMS Campaigns is a four-operation tag in the Zoom Number Management API. Two GET requests list SMS campaigns or get a single campaign by `{smsCampaignId}`. On a campaign's `phone_numbers` path, POST assigns a phone number to the campaign and DELETE unassigns it. The Zoom plugin for Claude lists them with these operation IDs:

```
GET    /number_management/sms_campaigns                                listAccountSMSCampaigns
GET    /number_management/sms_campaigns/{smsCampaignId}                GetSMSCampaign
POST   /number_management/sms_campaigns/{smsCampaignId}/phone_numbers  assignCampaignPhoneNumbers
DELETE /number_management/sms_campaigns/{smsCampaignId}/phone_numbers  unassignCampaignPhoneNumber
```